**Plain HTTP as a sign of which deployment you are running**

A self-hosted Claude Managed Agents server that answers over plain HTTP on a single Docker host suits development work, such as trying an agent or running a first session. It should not be treated as a production system. That description fits the Docker Compose stack. When the goal is production, Anthropic's recommendation is a Kubernetes deployment built from the two Helm charts that come with the release.